`group_by[]=product`, when applied to plugin activity in the Claude organization Analytics API, splits per-plugin install and invocation data for a given day into (plugin, product) rows. On this endpoint the product dimension has only three values:

```
cowork
claude_code
chat_cowork_unified
```

Each `AnalyticsPluginActivity` row carries its value in a flat `product` key, and the counts on the row are scoped to that plugin and product.